An agent that keeps context for up to 60 minutes, reaches external systems, reuses stored files across sessions and runs code to analyze data can be built without custom infrastructure, Anthropic said on May 22, 2025. The claim applied to Claude Opus 4 and Sonnet 4 used with four new beta features of the Anthropic API. Matched to those abilities in order, the features are extended prompt caching, the MCP connector for Model Context Protocol servers, the Files API and the code execution tool.